**500 files and 8,000 lines**

Up to 500 changed files and 8,000 changed lines is the default ceiling for a branch review in Claude Code's cloud code review. The numbers aren't fixed, so rely on the refusal message, which states the limits that apply, how big your diff is, and which files changed most. For a pull request that is too large, the refusal lists only its file and line counts. The check happens up front, before reviewers start, as part of ultrareview (`/code-review ultra`), a research preview feature.